**Q: Can the voice agent I build on Vapi run on Claude itself, or is Claude only inside that Composer helper?**

Your own agent can run on Claude. Composer is Vapi's Claude-powered assistant for building and configuring voice agents, but Claude's role on the platform extends past it. Customers building voice agents on Vapi can select Claude Sonnet or Opus as the intelligence layer of their agent. Two access routes are available for this: the direct Anthropic API and Amazon Bedrock. The Claude case study on Vapi described Claude as among the most heavily used models across Vapi's enterprise customer base.